**My async tool loop for the Claude API decided not to add a progress update this round. Throw the output away? Call the API anyway?**

Neither. Keep the output that the update carried, and send no request.

With async tools on the Messages API, a slow call is first answered with a `tool_result` whose `status` is `"running"`, and progress updates report new output while the work continues. When the code that adds results to `messages` skips one of those updates, the output hasn't reached Claude. The API reads a call's state only from the conversation, so holding on to unsent output is your application's job. Store it so that it can still go into a later result for that call, and leave the API alone for the skipped round.